While writing a validator for a desktop app that talks to Model Context Protocol (MCP) servers, a developer receives this tool input description and cannot tell which rulebook to check it against:

```json
{
  "type": "object",
  "properties": {
    "city": { "type": "string" }
  }
}
```

Nothing in it names a JSON Schema version, because it has no `$schema` field, the keyword that declares a schema's dialect. SEP-1613, the MCP proposal created on 2025-10-06, answers the question: when `$schema` is absent, a JSON schema embedded in an MCP message MUST conform to JSON Schema 2020-12. The developer therefore configures the validator to treat undeclared schemas as 2020-12 rather than guessing or falling back to draft-07. SEP-1613 is a Final historical record, so he also confirms the rule in the current MCP specification before shipping.